**Returning tool results to Claude via the OpenAI SDK: do `tool` and `function` role messages behave the same?**

They differ in content format and in how `name` is treated. In Anthropic's OpenAI SDK compatibility layer for the Claude API, a message with the `tool` role has full support for `tool_call_id` and for `content` as either a string or an array of `text` parts. Its `name` is ignored.

A message with the `function` role fully supports `content` as a string. Here `name` is mandatory, yet the layer disregards the value that you put in it. Keep the field on `function` messages even though its contents have no effect.